Ten days after buying a paid Claude plan, a customer in the United Kingdom changes their mind. They may still get money back, with the amount prorated by how much they have used, and Settings is a place to look, since the option may be offered there. This is the refund that customers in the UK and the European Economic Area (EEA) may receive within 14 days of purchase.